Marisol is an SRE working through a long incident review with Claude Code. She keeps asking for the same summary every twenty minutes, scrolling up through the terminal to compare it with the last one, and losing her place. What she wants is one page in a browser tab that stays current while the work goes on.

A Claude Code artifact does this. An artifact is a live, interactive web page that Claude Code publishes from the session to a private URL on claude.ai. Marisol opens it in her browser, and the page updates in place as the session continues, so she watches one tab instead of rereading scrollback. She can ask for it in plain language, describing the page she wants. Artifacts are available on Pro, Max, Ultra, Team, and Enterprise plans, with further availability requirements.